The client-journey skill in Zocks Advisor Intelligence, a Claude plugin for financial advisors, builds a client-ready dossier called a Client Journey for one household. Its contents include a lifecycle timeline with five stages, marked to show where the family sits today, and a relationship tree that takes in beneficiaries the advisor has never met. The Zocks MCP connection is required, and the skill refuses to run without it.